**Does a late result have to wait while I answer a programmatic call?**

*I figured that while Claude's code is running, the only thing I can send is the result it asked for. An earlier async job just finished. Must I queue it?*

There's no need. In the Claude Messages API, the `user` message that gives a programmatic tool call (one whose `caller` names code execution) its final result can also carry a late result of another, async call:

```json
{
  "role": "user",
  "content": [
    { "type": "tool_result", "tool_use_id": "toolu_02", "content": "3 files changed" },
    { "type": "tool_result", "tool_use_id": "toolu_01", "content": "Job 12: 227 passed, 1 failed: test_login" }
  ]
}
```

Here `toolu_02` is the programmatic call, and `toolu_01` was answered earlier with `status: "running"`. User text does have to wait: while Claude's code is unfinished, the message can contain only `tool_result` blocks.